When a Claude API response shows Claude first searching for a tool and then calling what it found, just one of those two calls needs a reply from the application. The discovered tool's `tool_use` call is run by the developer and answered with a `tool_result`. The search call is already complete, because Anthropic executes it server-side. Sending a `tool_result` for it gets the whole request rejected. The call to leave unanswered is the tool search tool's `server_tool_use` block, recognizable by an ID of the form `srvtoolu_...`.